**Q: Am I remembering correctly that plugin-dev's sample Kubernetes skill sets limits at double the requests?**

You are. The Kubernetes Operations skill in the plugin-dev plugin's advanced plugin example (`anthropics/claude-plugins-official`) advises limits of 2x requests for headroom. Requests are guaranteed resources and limits are the maximum allowed, and the skill says to always set both for production workloads. Its sample follows the ratio:

```yaml
resources:
  requests:
    memory: "256Mi"
    cpu: "250m"
  limits:
    memory: "512Mi"
    cpu: "500m"
```

The rest of its tuning advice is to start conservatively with low limits, monitor actual consumption, increase gradually based on metrics and match requests to typical usage.